An averaged or summed dashboard across hosts or pods can hide what individual shards are doing, which is why a verdict on a whole service should wait until the view is switched to max or broken out by host, pod or shard. The opposite mistake is picking one series out of a per-instance metric, because that series could be the final minutes of an instance that has died; the query should combine all series rather than select one by position. Anthropic's claude-tag-oncall plugin records both traps in the checklist used by its `incident-investigate` skill.